**Where do I find the JSON schema for Claude's computer use tool?**

I've defined custom tools on the Claude API before, and each needed an input schema. What do I write for mouse clicks and screenshots?

**Answer:** You write none. The computer use tool on Claude Platform is a schema-less tool: its schema is built into Claude's model, so you don't supply one as you do with other tools, and you can't modify it. For the `computer_toolset_20260801` client toolset, this entry in the `tools` array is a complete declaration:

```json
{"type": "computer_toolset_20260801"}
```

That entry gives a supported model, such as Claude Opus 5.5, 17 member tools, including `screenshot`, `left_click`, `type` and `zoom`. Your work goes into the code that runs those calls in an environment you control.